Transcribing a whole Zoom meeting calls for audio that combines every participant. The Zoom Meeting SDK supplies such a mix as mono 16-bit PCM, sampled at either 16kHz or 32kHz. In the Zoom plugin's meeting-bots guide, part of the anthropics/knowledge-work-plugins repository, the bot reads three values from the `AudioRawData` object, `GetBuffer()`, `GetBufferLen()` and `GetSampleRate()`, and gives them to its transcription service. The callback where this happens is `onMixedAudioRawDataReceived`.

```cpp
void onMixedAudioRawDataReceived(AudioRawData *data) override {
    // Format: 16-bit PCM, 16kHz or 32kHz, mono
    transcriptionService.process(data->GetBuffer(), data->GetBufferLen(), data->GetSampleRate());
}
```